Every time someone joins the finance team, Hana plans to add them to the private repository holding the team's Claude plugin so they can get it. Most of them never use Git.

Organization sync on claude.ai removes that chore. To distribute a private plugin on a Team or Enterprise plan, Hana places the plugin's folder inside the marketplace repository, the one whose `.claude-plugin/marketplace.json` lists the plugins, and references it there with a relative path that starts with `./`, such as `./plugins/deploy-tools`.

Organization sync packages each plugin during distribution, so members never need access to a separate source repository. They don't need access to the marketplace repository either, and their Git credentials aren't involved. They find the plugin under **Customize > Plugins**, or under **Plugins** where the sidebar shows that instead.